**`anthropic_rbac_group` data source: read-only attributes**

The `anthropic_rbac_group` data source, part of the Anthropic Terraform provider (public beta), describes one RBAC (role-based access control) Group through six read-only attributes. Five of them are strings and one is a list of strings:

```
created_at   (String)
id           (String)
name         (String)
role_ids     (List of String)
source_type  (String)
updated_at   (String)
```

A configuration reads these values and does not set them through the data source.